When linting and formatting rules must be applied the same way each time, counting on Claude to recall an instruction gives less consistent results than enforcing the rules deterministically, according to Anthropic's May 2026 guidance on running Claude Code in large codebases. The mechanism Anthropic recommends for these automated checks is the hook, a script that Claude Code runs when a given event occurs.